Attesting again to a control on the Security posture page in claude.ai changes the attestation that Anthropic has stored for that security control, provided that the save is not refused. The fields, such as the value, the time and the attesting account, are replaced. The comment, which is the written answer saved with an attestation, has three possible outcomes: it is kept, replaced, or deleted.